**Q: I use the plain Windows Command Prompt. Is it `set` or `setx` for Claude Code variables? I assumed they did the same thing.**

They differ in how long the value lasts. In Windows CMD, `set` assigns the variable for the current terminal session, and you run it before starting Claude Code:

```batch
set API_TIMEOUT_MS=1200000
claude
```

`setx` is the command for making the variable available in every session:

```batch
setx API_TIMEOUT_MS "1200000"
```

Once `setx` has run, open a new terminal and launch `claude` in it. The syntax also differs: the `set` line joins the name and value with an equals sign, while the `setx` line separates them with a space and quotes the value.